**Q: I work in plant maintenance, and monitoring tools usually take ages to configure. How long is setup with ARIA, and what does it produce?**

With ARIA (Adaptive Runtime Intelligence), the factory maintenance system that won Best Use of Claude Managed Agents at the Built with Opus 4.7 Claude Code hackathon, the plant is profiled within 15 minutes. A maintenance engineer uploads a manufacturer's PDF and answers four plain-language calibration questions. From that point, five agents watch live signals. If an agent detects a failure, or predicts that one is imminent, it produces a work order. The work order analyzes the component, the failure mode, the urgency, the parts and the intervention window.